**Which exception does Anthropic's Java SDK throw for each HTTP status from the Claude API? I guessed `AuthenticationException` for 401 and can't find it.**

For 401, Java uses `UnauthorizedException`. All the status exceptions live in the `com.anthropic.errors` package:

| Status | Exception |
| --- | --- |
| 400 | `BadRequestException` |
| 401 | `UnauthorizedException` |
| 403 | `PermissionDeniedException` |
| 404 | `NotFoundException` |
| 409 | `ConflictException` |
| 413 | `ContentTooLargeException` |
| 422 | `UnprocessableEntityException` |
| 429 | `RateLimitException` |
| 504 | `GatewayTimeoutException` |
| 529 | `OverloadedException` |
| Any 5xx | `InternalServerException` |

`InternalServerException` covers every 5xx response, 500, 504 and 529 among them. To treat a gateway timeout or an overload separately, place the `GatewayTimeoutException` or `OverloadedException` catch block ahead of it, since narrower classes must be caught first.